About 735 input tokens per tool definition is a computer use figure that belongs to Claude's older tool versions only. It was measured on `computer_20250124` and is paired with a system prompt overhead in the range of 466 to 499 tokens. Both values hold for `computer_20250124` and `computer_20251124`. A request that declares `computer_toolset_20260801` needs a different estimate, because these earlier numbers do not apply to it.